**The policy looks right but the attach still fails**

You have lined up the output of `aws kms get-key-policy` against the setup page's policy, and your customer-managed encryption key (CMEK) still won't attach on Claude Platform on AWS. What you need next is a record of the refused call. It tells you which principal was calling, and for cryptographic calls it adds the encryption context. Search the account that holds the key: the record is the denied `kms:` event in CloudTrail.